**How to get oriented in an unfamiliar repository with Claude Code in Claude Desktop**

These steps use Claude Desktop, the recommended starting point for Claude Code, and require a paid plan.

1. **Get the app.** Download Claude Desktop, sign in with your paid plan, and open the "Code" tab. The app already contains Claude Code, and your signed-in account carries over, so no separate install or login is needed.

2. **Choose the project.** Start a new session in the "Code" tab and select the folder that holds the repository. The terminal equivalent is `cd path/to/your/project` followed by `claude`. You don't attach or upload anything, since files are read on demand.

3. **Ask for an overview.** Claude Code explores files by itself, so the prompt needs no paths:

   ```
   Give me a 5-bullet summary of what this codebase does and where the entry point is.
   ```

4. **Locate code by describing it.** Ask where something such as user authentication is handled. When you can't name the symbol or the file, this is often faster than searching with `grep`.

5. **Set up project memory.** Run this command once for the project:

   ```
   /init
   ```

   It generates a file named `CLAUDE.md` in the project root that captures the conventions of your codebase. Every later session begins with Claude reading that file automatically, which means responses fit your project from the start. Running `/init` is the single highest-value setup step in Claude Code.